**Q: Our biggest competitor invented a catchy label, and I figured borrowing it in our copy is harmless. Would the brand-review skill in Anthropic's marketing plugin agree?**

A: It would not. The brand-review skill in the marketing plugin of Anthropic's knowledge-work-plugins repository lists terms that competitors have coined as something to avoid, and the reason it gives is "to prevent reinforcing their positioning". In the skill's view, repeating a rival's coined label strengthens the way that rival has positioned itself. The same guidance on competitor and category terms says to use the brand's own preferred framing for its product category and to settle on its preferred differentiation language.